**Review before saving, or save before review?**

*Habit tells me the reviewer should approve a patch before anything is committed. Is that how the final advisor check works for a Claude Haiku 4.5 coding agent?*

The order is reversed for the completion check. In Anthropic's alternative Haiku coding prompt for the advisor tool (beta on the Claude API, where an executor model consults a stronger advisor model), the executor calls the advisor when it believes the task is complete, but only after making the deliverable durable. The instruction reads: "write the file, save the result, commit the change."

Time is the reason. An advisor call takes a while, and if the session ends during it, a saved result persists while an unwritten one is lost. The earlier consult, before the first write or edit, still applies.